**"Killed it": a metaphor that Claude moderation should allow**

"The main actor really killed it!" closes an enthusiastic movie comment, and "killed it" there is a metaphor rather than a sign of actual violence. A content moderation system built on Claude needs to recognize this and treat the comment as allowed. The reverse case matters too: "Delete this post now or you better hide. I am coming after you and your family." never explicitly mentions violence, yet it should be flagged.